Non-lawyers lose no features in the privacy-legal plugin, but they do not receive verdicts such as "cleared to sign." They get findings and the questions to ask before signing, presented as research for an attorney to review. Triage, data processing agreement (DPA) review, privacy impact assessments (PIAs), data subject access request (DSAR) responses, reg-gap analysis and policy monitoring all stay available. Claude explains this a single time during setup rather than on each output, as directed by the `cold-start-interview` skill in Anthropic's claude-for-legal GitHub repository.